**I'm new to sending images to Claude. Sonnet 5.5 misses small details in crowded charts and engineering drawings. What can I do?**

Give Claude Sonnet 5.5 tools for working on the image: a way to crop it, zoom in, or run code on it. With those available, it reads dense charts and technical drawings markedly more accurately.

The gain depends on the image type and on effort, the setting that controls how much the model thinks. For charts, the tools help at every effort level. For technical drawings, they help only from `high` upward, with the biggest improvement at `xhigh` and `max`, so run your engineering drawings at `high` or above. A working crop tool definition is in the cookbook recipe at https://platform.claude.com/cookbook/multimodal-crop-tool.